A Python cell that runs longer than 90 seconds during programmatic tool calling (code in Claude's sandbox calling other tools in the request) comes back from the Claude API's code execution tool as an ordinary result. Two signs mark the overrun: `return_code` is non-zero, and the output carries the status message `detection_timeout`. When an entire tool call goes over the maximum execution time, the API reports something different, the `execution_time_exceeded` error code.